Half a day of admin every month is what one solo entrepreneur got back by delegating new-client paperwork, according to Anthropic's customer story about Qonto. He was passing along two or three new clients each day, and for these the client was created and the invoice drafted in a single go. The work was done by the operator agent, the Claude-based agent in Qonto's banking and bookkeeping app that handles frequent, repetitive tasks.